**Stopping conditions for the Agent Skill eval loop**

The eval loop for an Agent Skill, in which you propose changes, apply them, rerun the test cases, grade, and review with a human, has three stopping conditions. Stop when you are satisfied with the results, when human feedback is consistently empty, or when you no longer see meaningful improvement between iterations. Empty feedback means the reviewer found that the output looked fine. Any one of the three is a reason to finish.